**Q: We run our ticket sales through quinbook. Is there a way to just ask Claude about it in normal words?**

Yes. The Claude marketplace lists a plugin called Quinbook, and its listing describes it as a way to talk to your quinbook ticketing system in plain language. The plugin turns parts of that system into tools that Claude can call: bookings, slots, the calendar, contacts, coupons, and cart and order operations. A tool here is a function Claude invokes on your behalf, so a request typed as an ordinary sentence, such as a question about slots or a coupon, can be handled through one of those tools.